In the Smart Embed Event Contract, a reference file from the phone skill of the partner-built Zoom plugin for Claude, contact search and contact match each show up twice. Among the event types that Zoom Smart Embed emits are `zp-contact-search-event` and `zp-contact-match-event`. Among the core initialization and command messages are `zp-contact-search-response` and `zp-contact-match-response`. Each contact operation therefore has one name ending in `-event` and one ending in `-response`.